**`jq -re` with `decode-token` output**

`jq -re` is the form to use when a claim pulled from Claude Code's `self-hosted-runner decode-token` output decides an authorization question. If the claim is absent from the session JWT, `jq -re` exits non-zero, so the script can stop. With `jq -r`, the literal string `null` would be passed downstream. This matters in wrapper scripts for self-hosted environments (public beta on Team and Enterprise plans), for example:

```bash
CREATOR_SUB=$("$CLAUDE_RUNNER_CLAUDE_BIN" self-hosted-runner decode-token \
 | jq -re '.act.sub // "" | select(startswith("user:"))') \
 || { echo "decode-token: verification failed or no human creator" >&2; exit 1; }
```